A Zoom Team Chat request that succeeds from curl yet breaks in the browser is explained by a blocked client or by old JavaScript still in the cache. Messages that fail to send even though OAuth completes are explained by incorrect scopes or a mismatched app type. These two diagnoses are branches of the fast decision tree in the partner-built Zoom plugin's Team Chat 5-Minute Preflight Runbook.